**Our plugin failed its content scan, but we think the result is wrong. Can anyone let it through?**

Yes, in claude.ai. On Claude Enterprise, organization owners can allow a plugin version whose content scan failed, and so can members whose custom role can manage **Libraries**. Content scanning is the organization setting that scans newly stored plugin versions and reports the result in `content_scan`.

After the version is allowed, the Plugins API can report its scan as `completed` with a `warn` assessment, carrying the failed scan's `reason`. For as long as it reads that way, the normal rules for `warn` apply: members can be served the version, and you can make it the served version by setting `served_version_id` with `POST /v1/organizations/plugins/{plugin_id}`.